A designer at a small film studio reports a stolen laptop on a Saturday. The studio's developer planned to script this response for their Claude Enterprise organization but never created an Admin API key.

No key is needed for the immediate response. After the designer is signed out of the identity provider or disabled there, an owner opens the Members page of claude.ai organization settings (`https://claude.ai/admin-settings`) and uses the **Sign out everywhere** action. It stands in for the email lookup, the `POST /v1/organizations/users/{user_id}/sign_out` request (in beta) and its retries.

One limit applies: an owner can't run the action on their own account. An owner who loses a device signs out their own sessions from their account settings in claude.ai. For future scripting, the developer creates a key with `write:members` and `read:members`.